**The attached spreadsheet that Claude won't open**

Grace, a financial analyst, attaches a CSV from her Downloads folder to a local Code session in Claude Desktop. Claude can't read it. She tries an `@` mention, then switches permission modes, and neither helps.

Her administrator has set `blockReadsOutsideWorkingDirectories`. The working directories are the session's folder plus any allowed roots listed in `allowedWorkspaceFolders`, and under this key Claude's file tools refuse to read outside them in every permission mode. In a local session, Claude also cannot read a file that is attached or `@`-mentioned from outside the working directories.

Grace should move the CSV into the session's folder or an allowed folder first, and then attach or mention it. The key requires Claude Desktop 1.46388.1 or later, and the block applies only in sessions running Claude Code v2.1.257 or later.